Months ago, Olek, a platform administrator at a regional bank, wrote down a list of features that the branch staff's role covered. He now wonders whether the saved list can still stand in for the role's single `capability_access_all_ga` row.

It cannot be relied on as permanent. In the permissions returned by the Claude API's List RBAC Role Permissions endpoint (`GET /v1/organizations/rbac_roles/{rbac_role_id}/permissions`, Claude Enterprise organizations only), `capability_access_all_ga` is a blanket action on an `organization` resource. The broader mode, `capability_access_all`, grants every product-feature entitlement except `inference_hooks_inspection`. The `_ga` mode grants the subset of those that are for stable features, as that subset stands at permission-check time, not as it stood when Olek took notes.

Neither mode grants model-access entitlements, so the row tells Olek nothing about which models the role may use.